**Why captured SDK traffic may show no `x-api-key` header**

A developer inspecting the HTTP traffic of a Claude SDK while it calls Claude Managed Agents (beta) may find the API key sent as a bearer token. That is expected for SDK releases that send version `2026-10-21`:

```
anthropic-version: 2026-10-21
Authorization: Bearer <key>
```

Both an API version and a key are mandatory on every endpoint. The version travels in `anthropic-version`. The key is accepted in either `Authorization: Bearer <key>` or `x-api-key`. The beta header, `anthropic-beta`, is a further requirement for Managed Agents endpoints.